**Looking at three linked organizations out of twelve**

A parent with twelve child organizations linked under it normally gets Claude usage and cost summed over the children. Narrowing the report to three of them means listing their IDs, and a listed ID that isn't one of the parent's children contributes nothing. Seeing children individually calls for a grouping that gives each one its own rows. In the Usage and Cost Analytics API (beta), the filter is `organization_ids[]` and the grouping is `group_by[]=organization_id`. Both are reserved for a parent organization's key.